**What a listed Plugin version reports**

One sample version entry from Anthropic's Plugins API (for Claude Enterprise organizations only) records creation details in `created_at` and `created_by`, and descriptive text in `display_name`, `description` and `release_notes`. It also has `manifest_version`, `plugin_id` and `reach`. Under `components`, each entry has a `name`, `description` and `type` such as `"skill"`, while `content_scan` holds `assessment`, `reason` and `status`. The `id` begins with `pluginver_`, as in `pluginver_01KaZmQpRsTuVwXyZ2b4c6d8`. This object, returned by List Plugin Versions, has the `type` value `"plugin_version"`.